An engineer supporting a hotel chain's booking assistant has to tell the infrastructure team what must run in their data center so that Claude can reach an internal reservations MCP server. They also ask what happens if the single host goes down for maintenance.

For MCP tunnels on Claude Platform (research preview), the answer is the tunnel stack: two containers run inside the company's network to attach to a tunnel. One is the proxy, Anthropic's component that routes requests to internal MCP servers. The other is cloudflared, the connector that dials out of the network.

A stack serves exactly one tunnel. For availability, the engineer can replicate that same stack across several hosts, so the deployment does not rest on one machine.